**Q: Someone on our team disabled the Compliance API for a few days. Did we lose the records of Anthropic staff viewing our content during that gap?**

No. With Access Transparency enabled, Anthropic goes on recording its events whether the Compliance API is on or off. These are the `anthropic_access` activities written when Anthropic personnel view your covered content.

Switching the Compliance API off affects only your ability to read them. While it's off, you have no access to the events. Once it's turned back on, the Compliance API Activity Feed returns them, including those recorded during the days it was disabled. To review the gap, re-enable the Compliance API and query the feed for that period with the `created_at.gte` and `created_at.lt` filters.